`base_url` and `ANTHROPIC_BASE_URL` are two routes to one setting in the Anthropic Python SDK: the server that receives Claude API requests. The first is an argument of `Anthropic(...)`, and the second is an environment variable. The argument can share a constructor call with `http_client`, which supplies a custom HTTP client such as the SDK's `DefaultHttpxClient`.

```python
from anthropic import Anthropic, DefaultHttpxClient

client = Anthropic(
    base_url="http://my.test.server.example.com:8083",
    http_client=DefaultHttpxClient(proxy="http://my.test.proxy.example.com"),
)
```